For status and decision queries, a newer result ranks above an older one; that factor is called freshness. A result that carries more context also ranks higher, under the factor called completeness. The other two of the four factors are relevance to the query intent and authority. Claude is given this ranking scheme by the `search` skill of Anthropic's enterprise-search plugin, which searches a user's connected tools in one query.